Retyping confirmation details is the part of conference season that Shabnam Katz, a university researcher, dreads most. Some bookings arrive by email, some she arranges by phone, and some she only decides on while thinking aloud.

Tineo, a travel-planning service with a plugin for Claude, accepts plans in four ways. She can add a plan directly, which suits the dinner she arranged by phone. She can forward a booking confirmation, which suits the hotel email. She can connect an email account, provided it is a supported one. Or she can tell Claude or the Tineo assistant what she wants to add or change, in ordinary conversation. The Claude route needs a Tineo account and the plugin connected. A change requested this way updates her Tineo itinerary only, so the reservation held by the hotel or airline stays as it was.